**Q: If Claude filters out nearly everything, how do I know it didn't toss something good?**

The grant-rfp-writer skill in Anthropic's Small Business plugin tells Claude to report the counts at each stage and the reasons for cuts, since an owner only trusts a filter when they can see what it threw away. Its sample report:

```
DIBBS, Jul 24: 312 solicitations
  → 47 in your NAICS
  → 19 small-business set-aside
  → 11 within your size range
  → 4 with feasible deadlines
  → 2 recommended for full go/no-go review

Cut for deadline: 5 (all due within 3 days)
Cut for size: 8 (over USD 2M, above your bonding)
```

Near-misses are shown once a week, not daily. Repeated patterns in the cuts are strategic information: if bonding capacity is killing eight bids a week, that is a business decision worth raising.